A karaoke bar's app writes one-line intros for each singer, and its developer wants Claude to skip the reasoning step. The Java setting that does this works in one test run and draws a 400 error in two others.

The setting is `ThinkingConfigDisabled` in the Claude API Java SDK, and whether it is accepted depends on the model and on effort, the level set through `OutputConfig`.

Claude Opus 5 accepts `ThinkingConfigDisabled` when effort is `HIGH` or lower. Combined with `XHIGH` or `MAX`, it returns a 400.

Claude Opus 5.6, Claude Sonnet 5.6 and Claude Opus 5.5 reject it with a 400 whatever the effort, because thinking is always on for them. On those three, the developer drops `.thinking(...)` and reduces thinking depth through effort:

```java
.outputConfig(OutputConfig.builder()
    .effort(OutputConfig.Effort.LOW)
    .build())
```